People who want to query and explore their OpenReplay replays and analytics through Claude can add a plugin made for that purpose. It is called OpenReplay, and the Claude Marketplace lists it at the address claude.com/marketplace/plugins/openreplay. On that marketplace page, the link for adding it to Claude is labeled "Add to Claude."